**Cache read rate when upgrading from Claude Sonnet 5.5 to 5.6**

*We lean hard on prompt caching with Sonnet 5.5. Does the cache read percentage change on Sonnet 5.6? We may try other Claude models later too.*

It stays the same for this upgrade. Claude Sonnet 5.5 and Claude Sonnet 5.6 both bill a prompt cache read at 5% of the base input price, which on Claude Sonnet 5.6 is $0.10 per million tokens against $2 for input. Claude Opus 5.6 and Claude Opus 5.5 also use 5%.

Recheck the rate for any other move, because it differs by model. Claude Fable 5.2, Claude Fable 5.1, Claude Mythos 5.2 and Claude Mythos 5.1 charge 2.5%. Models in neither group charge 10% of their base input price.